**I tucked `cache_control` inside my tool's `input_schema`. Is that the right nesting?**

No, move it up one level. In a Claude API tool definition, the prompt caching marker `cache_control` is a key of the tool object itself, a sibling of `name`, `description` and `input_schema`. In this `tools` array, `get_time` comes last and is the only entry with the marker, yet `get_weather` is cached too, because every tool up to and including the marked one forms a single cached prefix.

```json
"tools": [
  {
    "name": "get_weather",
    "description": "Get the current weather in a given location",
    "input_schema": {
      "type": "object",
      "properties": { "location": { "type": "string" } },
      "required": ["location"]
    }
  },
  {
    "name": "get_time",
    "description": "Get the current time in a given time zone",
    "input_schema": {
      "type": "object",
      "properties": { "timezone": { "type": "string" } },
      "required": ["timezone"]
    },
    "cache_control": { "type": "ephemeral" }
  }
]
```